`CLAUDE_CODE_INSTALL_SKIP_PATH` is an environment variable read by the Claude Code installer. Setting it to `1` opts out of the installer's PATH update, so PATH, the list of directories your shell searches for programs, stays as it was. If your shell then can't find `claude` in a new terminal, add the install directory yourself: `~/.local/bin` on macOS and Linux, or `%USERPROFILE%\.local\bin` on Windows.